**Reference: what happens to skipped questions in `/scaffold-commerce-agent`**

The `/scaffold-commerce-agent` command (commerce-builder Claude Code plugin, repository anthropics/commerce-agents) has Claude put twelve interview questions in a single message. Answers are prefilled from the command's arguments and the repo, and Claude says what it inferred. An unanswered question falls back to a default, which is listed as an assumption when the plan is played back. An open role is handled differently: the command asks whether the agent is shopping, merchant, or both before proceeding.

Four of the defaults follow.

| Question | Default when skipped |
|---|---|
| Route to the model | The Anthropic API, rather than a cloud platform (see `docs/deployment.md` for client class and model ids) or a gateway serving `/v1/messages` with streaming |
| Identity | A fixed development principal (the user or merchant identity) bound at session start, a TODO naming its future source, and the server's clock; the memory-personalization flow stays unindexed until a real principal exists |
| Merchant approval | No approval surface yet, pending, and `require_host_approval=True`, so `apply_change` succeeds only for a change the surface marked approved, whatever is typed in chat |
| Memory | `enable_memory` is on; `memory_retention_days` and `memory_blocked_patterns` in `BaseAgentConfig` keep their own defaults unless the user names values |

Defaults carry the most weight in the prototype lane, which applies when the user says prototype or demo. That lane asks questions 1, 2, and 10 (role, language, and domain) and where the data is, accepting a CSV or JSON export as an answer. It defaults everything else and uses the console as the shell.